Member sync is one of the choices offered when a Claude Enterprise admin triggers a manual SCIM sync, alongside group sync or both together. It updates the organization's record of which members are mapped to seats, seat tiers and seat roles. The seat roles are Custom, User, Admin and Owner. Running a member sync can affect members' login access to Claude.